Halfway through drafting a policy brief with Claude, an analyst realized he needed proper citations. Claude suggested a research database in the chat, but he had never used it and had no account there.

What Claude suggested was a plugin, a connection between Claude and an app or tool. Claude can bring up a relevant plugin in chat at the moment a user needs it, and a research database for citing sources is the example Anthropic gives. The catch is that new users often need an account before they can add one. Sign in with Claude, which Anthropic launched in beta on December 16, 2026, lets the analyst create that account with his Claude account, provided the plugin supports it. Anthropic says this makes plugins easier to add and leaves fewer logins to manage.